Readers of a recipe blog know the pattern: a long story, then the ingredients far below. A meal-planning agent wastes turns inching down the page even when it has already identified the ingredients heading.

With the browser use tool (`browser_toolset_20260801`) on the Claude API, there are two ways to move the view. `scroll_to` takes `target: RefTarget`, a reference to an element, and brings that element into view. It fits when the heading already has a reference.

`scroll` works by position. Its `target` is a `CoordinateTarget` in the viewport, `scroll_direction` is `"up"`, `"down"`, `"left"`, or `"right"`, and the optional `scroll_amount` counts scroll-wheel notches from 1 to 10, with 3 as the default. It fits exploring a page step by step, or moving sideways through a wide nutrition table. The 1 to 10 range is stated to Claude but not enforced by the API, so your executor validates it.